The Atlan plugin for Claude Code, a data catalog plugin, has three additional tools beyond its default set. One performs structured asset search, one performs DSL-based querying (querying with a domain-specific language), and one performs SQL execution. None of the three is enabled by default. They are available only via tenant feature flags, unlike the plugin's other 12 MCP tools.